Diego picked up yesterday's Claude Code conversation with `--resume` and noticed that the line his mod had added to the terminal transcript was missing. Earlier in the week it had also vanished partway through a long session.

That line is a row, added with `$.ui.place` in Claude Code v2.1.314 or later, and it isn't permanent. A row is removed in three cases: the conversation ends, the user rewinds to a point before the row, or the conversation is compacted. The compaction case applies only outside fullscreen rendering. Resuming with `--resume` doesn't restore a row.

To get it back, the mod makes the call again:

```javascript
await $.ui.place({ id: 'build-status' })
```

If Diego's mod makes this call in a command's `command.run` hook, running that command once more shows the row again.